**Required edits to `customer-key-setup.md`**

The `customer-key-setup.md` template tells a customer how to create their own encryption key for Enterprise Frontier Safeguards (EFS) on Claude Platform. It ships with placeholders, such as these two lines:

```markdown
- Organization ID: <ORGANIZATION_UUID>
- User profile ID: <USER_PROFILE_ID>
```

The platform changes it in three ways before sending. Each `<ORGANIZATION_UUID>` becomes the ID of the organization carrying customer traffic, each `<USER_PROFILE_ID>` becomes that customer's user profile ID, and a destination for the key details is added. Both placeholders also appear in the AWS key policy block, so every occurrence needs replacing.